**Q: Users often type two or three lines in a row before they want an answer. With the Claude SDK's message thread helper, must each line be its own API call?**

It doesn't have to be. The helper for message threads (a Claude API beta behind the `message-threads-2026-08-12` header) has `thread.append(...)`, which adds messages to the thread and makes no request. In C# and Go the method is `thread.Append(...)`, and in PHP it is `$thread->append(...)`. Append each line as it arrives, then send a turn when the user is ready. After a refusal, the helper takes back the messages passed to the refused call, but appended messages stay staged and go out on the next turn. If one of them caused the refusal, start a new thread from the params without it.